A coding rule might be meant for a whole organization, for one repository, or for a particular path. These three levels, organization, repository, and path, form the hierarchy across which rules are scoped in the Qodo Skills plugin. That plugin, listed in the claude.com marketplace, connects Claude Code to the Qodo platform so that developers can enforce the rules before they commit.